`workspace`, when it appears in the `info`-level `/v1/agents` `request` log line, is a stop signal during setup of workload authorization grants (beta) in self-hosted Claude Managed Agents. Listing agents through the API produces the line. With that field present, the standard steps can open other hosts, so read the `config.mcp.allowed_hostnames` rules in the documentation in your release's archive. Continue only on status `200` with no such field. A missing line or a different status means you fix the call or the log level and try again.